`list` and `stream` on `client.beta().sessions().events()` are the two beta methods in the Anthropic Rust SDK for reading the events of a Managed Agents session. `list(EventListParams)` calls `GET /v1/sessions/{session_id}/events` and returns `Page<BetaManagedAgentsSessionEvent>`. `stream(EventStreamParams)` calls `GET /v1/sessions/{session_id}/events/stream` and returns `EventStream<BetaManagedAgentsStreamSessionEvents>`. The item types differ between the two.

```rust
// list_params is an EventListParams
client.beta().sessions().events().list(list_params).await

// stream_params is an EventStreamParams
client.beta().sessions().events().stream(stream_params).await
```